**Shortening the wait between rounds safely**

Each round of hill-climbing a Claude-powered app has to wait for its eval pass to complete, so a slow pass slows the whole loop. Speed carries a risk where quota is shared: if someone else sends a burst while a highly parallel runner retries in a hot loop, cases end up scored as zero. The `/claude-api hillclimb` loop therefore pairs two things, retries that back off with jitter and runner concurrency kept at the maximum up to the rate limit.